A typo-ridden description of `lookup_trail` gets corrected on Tuesday, while hikers still have open conversations with a trail-guide app on Claude Mythos 5.2. The app does not use the `inline-tools-2026-09-15` beta. Should the fix reach conversations already under way?

Not under the same name. Preserved thinking requires the tools sent with a replayed `thinking` block to match the ones recorded when it was produced, and without that beta a same-name description or schema change has no append-only form. Two safe choices remain:

1. Keep the first-sent bytes of `lookup_trail` for the life of each conversation and accept the stale definition.
2. Offer the changed text under a new name, such as `lookup_trail_v2`. Adding a tool has the append-only form `tool_addition`.

For typos the first choice is probably enough. A schema change that must take effect immediately calls for the second.